# Case Notes: Claude in Litigation and Claims Work

Anthropic's Claude for legal teams page carries four accounts from people who use Claude on disputes and claims. They range from one person preparing for trial to companies that build on Claude.

**Case 1: A platform built for one trial.** A user with virtually no coding background built a litigation platform on Claude because it was needed for a real trial. The breakthrough, this user said, was treating Claude like a member of the case team and onboarding it with chronology, key excerpts and themes, "the way you'd onboard a partner joining mid-case."

**Case 2: Getting evidence in.** Holland & Knight said it was applying Claude across many litigation workflows and saw significant potential in the right context. The firm credited Everlaw, which offers access to its tool through an MCP (a Model Context Protocol connection), with letting it bring the right evidence into the equation.

**Case 3: Testing for invented authority.** Another customer runs every model through 24+ legal-specific scorers. Citation accuracy, ungrounded case quotes, memory leakage and refusal correctness are among them, because the customer regards an authoritative-sounding hallucination as worse than no answer in litigation. By its account, Claude wins these internal bake-offs every time on the metrics that matter for legal work, with grounding and citation faithfulness singled out.

**Case 4: Large records.** EvenUp described PI law as requiring reasoning across large volumes of medical records and billing data. It said Claude Opus 4.8 delivered a new level of reasoning, reliability and long-context performance, and that EvenUp layers its proprietary PI data, domain expertise and purpose-built workflows on top.